**Why the Inventory table shows Version and no scan results**

An Owner of a Claude Team or Enterprise organization who sees a Version column in the plugin Inventory table, and no scan results, is looking at an organization where scanning is off. Turning it on makes that column Security scan, with a result for each plugin or skill. The switch is named Skill and plugin security scanning, and it is on the Policy tab of Organization settings > Plugins & skills.